The Raindrop MCP server, listed in the Claude marketplace, offers tools for dashboards, annotations, and memory. Its dashboard tools are `create_dashboard`, `edit_dashboard`, and `annotate_dashboard`. A separate annotation tool is named `annotate_items`. Memory, which is also one of the Raindrop data types a user can query, is handled by `create_memory` and `delete_memory`.